**Q: The cheap Claude model won our trial on everyday tasks, yet production spend barely dropped. What did we miss?**

Probably the tail. On the typical task every model looks similar and the cheapest looks best, so a comparison at the median is misleading. The bill is decided by the tasks the cheap model fails: each failure still bills its tokens, then the retry, then whatever it costs downstream.

Spend also concentrates in hard tasks when nothing fails. In one 20-problem research run, two problems carried 43% of the spend.

Redo the comparison on the hardest tenth of your workload, and rank the Claude models by cost per completed task on that slice, with pass rate read beside it.